Sorting incoming vendor emails for a wedding-planning platform costs more than the owner likes, and the developer fears that a cheaper model would force him to truncate long threads.

Two lower-priced current models have the same size limits as Claude Opus 4.8. Claude Sonnet 5.6 and Claude Haiku 5.5 each offer a 1M-token context window and a 128K-token max output, and each defaults to `medium` for the effort parameter on the Claude API. They differ elsewhere. Claude Sonnet 5.6 costs $2 per million input tokens and $10 per million output tokens, has always-on adaptive thinking (the model decides how much to think), and has a reliable knowledge cutoff of October 2026. Claude Haiku 5.5 is priced from $0.10 input and $0.50 output per million tokens, which are starting prices. It has adaptive thinking, without the always-on designation, and a June 2026 cutoff.